`client.close()` shuts an Anthropic Python SDK client at the moment you call it. It is optional and is one of three ways that a client gets closed. The default needs no code: the SDK closes the underlying HTTP connections when the client is garbage collected. The remaining way is a `with Anthropic() as client:` block, which closes the client on exit.

```python
from anthropic import Anthropic

client = Anthropic()

message = client.messages.create(
    model="claude-opus-5-6",
    max_tokens=1024,
    messages=[{"role": "user", "content": "Hello, Claude"}],
)

client.close()
```